**Four habits that leave a Claude Console organization untidy, and their fixes**

The Admin API lets scripts manage members, invites, workspaces and API keys. Four habits undermine that automation.

**Deactivating a key and never looking at the result.** A request that removes access can fail, and when it does the access stays as it was. In the Python SDK, inspect what comes back:

```python
import anthropic

client = anthropic.Anthropic()

api_key = client.organization.api_keys.update(
    "apikey_01Rj2N8SVvo6BePZj99NhmiT", status="inactive"
)

if api_key.status != "inactive":
    raise RuntimeError(f"{api_key.id} was not deactivated")
```

Apply the same check to every member removal in an offboarding job.

**Letting keys age unattended.** Monitor how each key is used, audit its `expires_at` value, and rotate keys periodically.

**Keeping leftovers.** Archive workspaces that nobody uses, and delete pending invites you no longer want accepted. Audit member roles and permissions on a regular schedule. Labels such as "test2" slow that audit down, so give workspaces and keys meaningful names and descriptions.

**Building oversight data by hand from member and key lists.** Dedicated APIs already exist for the questions an administrator tends to ask:

- The Compliance API returns audit and activity data. A Console Admin API key reaches only part of it, so confirm the key type before depending on it.
- Organization webhooks send events about enforcement actions on your organization's user profiles to endpoints you register.
- The Rate Limits API reads the limits configured for the organization and its workspaces, and sets workspace limits.
- The Claude Code Analytics API reports on developer productivity and Claude Code adoption.